**Require approval for each fetch (Claude for Government)**

**Require approval for each fetch**, under Integrations on the Claude for Government **Config** page, requires approval each time Claude uses web fetch, the tool that fetches web pages. It applies to Claude Desktop and Claude Code and is off by default. When it is off, fetches in Chat and Cowork run without asking, and Code sessions follow Claude Code's usual permission rules. On Claude Desktop 5.11492.0 or later, members can still set **Web fetch** to Always ask or Blocked for themselves.